A physiotherapist can't pick up the phone during appointments. By Friday he has lost track of who rang, which calls were junk, and what time one caller suggested for a meeting.

The Popcorn plugin connects a phone number to Claude, and it handles incoming calls as well as outgoing ones. According to its Claude marketplace listing, the Popcorn Assistant, which makes calls for the user, also screens spam and takes messages. The listing names three things that he can then ask Claude for: what a caller said, a detail found in a transcript, or a catch-up on follow-ups from the week. For the forgotten meeting time, he would ask Claude to find that detail in the transcript of the call.